`getUserFriendlyError` is the example function with which the partner-built Zoom plugin (anthropics/knowledge-work-plugins) turns Zoom REST API error codes into readable text. Two of the entries in its `errorMap` object cover a missing user and a bad request. Code 1001 yields "User not found. Please check the email address." Code 300 yields "Invalid request. Please check your input." The entries read:

```javascript
1001: 'User not found. Please check the email address.',
300: 'Invalid request. Please check your input.',
```